An agent that needs three tools from an internal MCP server offering twenty should be given those three and no others. In Claude Managed Agents (beta), each MCP tool that a self-hosted sandbox worker serves puts its name, its description, and whatever it returns in front of the model as untrusted input, which can affect how the agent handles its other tools. The place to make the selection is the declaration step: create a custom tool (a tool that your own code runs, declared with `"type": "custom"`) only for the server tools that you mean the agent to call.